**Q: I came across something called RelayOrb while browsing the Claude marketplace. What does it actually do?**

RelayOrb is a plugin in the Claude marketplace, and its listing names three jobs. It generates RelayOrb gateway configurations. It also checks request reservations against app budgets. Its third job is setting up local MCP recording, where MCP refers to the Model Context Protocol. The listing's own one-line summary reads: "Generate RelayOrb gateway configurations, check request reservations against app budgets, and set up local MCP recording." The marketplace page for RelayOrb has an "Add to Claude" link for the plugin.